**Where memory versions are found in the Claude API beta**

Looking up memory versions in the Claude API beta starts from the memory store's identifier: `memory_versions` follows `{memory_store_id}` directly and is not nested below a particular memory. To list the versions, call:

```
GET /anthropic/v1/memory_stores/{memory_store_id}/memory_versions
```

To fetch just one, append its identifier:

```
GET /anthropic/v1/memory_stores/{memory_store_id}/memory_versions/{memory_version_id}
```

The beta reference names these List Memory Versions and Retrieve a Memory Version.